Drift, wash-sale coordination, the draft plan and the rationale memo all depend on holdings, so a rebalance review without them has nothing to review. When the connected portfolio system identifies the household and generates reports but nothing connected returns structured holdings, Claude is told to request them in one turn and hold off writing. The request covers quantity, market value and cost basis for every holding, plus the registration of every account. Other missing sources don't halt the work; this single exception is set by the portfolio-rebalance-review skill in Anthropic's Claude for Financial Advisors plugin.